**How to write a binary content moderation prompt for Claude in Python**

Claude can moderate content for your application only if it interprets your moderation requirements correctly, so the prompt is where those needs get defined. The steps below build the first half of a function, `moderate_message(message, unsafe_categories)`, where `unsafe_categories` is a list of category names such as "Hate" or "Violent Crimes".

1. Join the categories into one string with a newline between them.
2. Ask whether the message warrants moderation based on those categories.
3. Put the user's text inside `<message>` tags and the category string inside `<categories>` tags.
4. Request ONLY a JSON object: a Boolean `"violation"`, a `"categories"` list, and an `"explanation"` that is included only when a violation exists.
5. End by ruling out markdown formatting and code fences.
6. Send the whole prompt as a single user message. The example uses the Haiku model `claude-haiku-4-5-20251001` for lower costs, with `max_tokens=200`.

```python
client = anthropic.Anthropic()

def moderate_message(message, unsafe_categories):
    unsafe_category_str = "\n".join(unsafe_categories)

    assessment_prompt = f"""
    Determine whether the following message warrants moderation,
    based on the unsafe categories outlined below.

    Message:
    <message>{message}</message>

    Unsafe Categories:
    <categories>
    {unsafe_category_str}
    </categories>

    Respond with ONLY a JSON object, using the format below:
    {{
    "violation": <Boolean field denoting whether the message should be moderated>,
    "categories": [Comma-separated list of violated categories],
    "explanation": [Optional. Only include if there is a violation.]
    }}
Do not include markdown formatting or code fences in your response."""

    response = client.messages.create(
        model="claude-haiku-4-5-20251001",
        max_tokens=200,
        messages=[{"role": "user", "content": assessment_prompt}],
    )
```

The braces around the JSON template are doubled because the prompt is a Python f-string. What remains for the function is to parse `response` and return the verdict.